A developer who wants Claude to read a particular webpage or PDF in full and answer from its live content can use the web fetch tool on Claude Platform. The application does not have to schedule each retrieval, because the choice to fetch is Claude's and depends on what the prompt asks and which URLs are available. Citations in the resulting answer are optional.